**What decides whether a Managed Agents session can be traced?**

*Model, or where it's hosted?*

The platform decides it. OpenTelemetry tracing for Managed Agents, which records a session as spans for Sessions API requests and agent turns, has the status "Available" on three platforms:

- the Claude API
- Claude Platform on AWS
- Claude Models on Google Cloud (Anthropic managed)

On those three it covers all models, so the Claude model you choose makes no difference. The other four platforms that support OpenTelemetry have no Managed Agents entry. They are Amazon Bedrock, Amazon Bedrock (bedrock-runtime), Claude Models on Google Cloud (Google managed) and Microsoft Foundry, and each of them lists only the Messages API.